# Questions and answers: the `identity: aws_credentials` entry of the self-hosted Agent Proxy

**What does the entry do?**
In the secrets file of Claude Code's self-hosted Agent Proxy, `identity: aws_credentials` replaces an entry's `material` field. When a credential saved in your organization's settings uses the proxy's AWS identity, the proxy signs the session's request as that identity.

**Can I add one entry per AWS service, or use wildcard hosts?**
No on both counts. A secrets file may contain a single entry of this kind, and its `allowed_hosts` must be exact hosts. Signing happens only for those hosts.

**Which IAM role does a Kubernetes pod use?**
Its own, assigned through EKS Pod Identity or IAM roles for service accounts (IRSA) before the entry is added. The proxy falls back to the node's role if the pod lacks a role or other AWS credentials and instance metadata is reachable.

**May the role have an administrator policy while we test?**
No. Administrator-level policies and rights to manage IAM are ruled out, as are Owner and Editor roles. Limit secret reads to the secrets the proxy itself reads, and leave secret stores and other risky hosts out of the entry.

**Can sessions deploy code with it?**
Not in an account hosting the proxy, a runner, or the orchestrator, nor in one holding the proxy's identity or secrets. There, grant no rights to change VMs, read disks, or deploy or run code.

**How do I connect a credential to the entry?**
Restart the proxy after adding or editing the entry. Then add a new custom connector to a bundle, under the conditions that apply to secret references. Choose **AWS attached IAM role** from the **Self-hosted agent proxy** group as the **Credential type**, list the entry's hosts in **Allowed websites**, and click **Connect**.